**Test plan for a function that reads Claude's JSON output**

The function under test receives responses from Claude Sonnet 5.6 or Claude Opus 5.6 to requests that set `output_config.format`, which constrains the reply to a JSON schema. It must look at `stop_reason` before it parses anything. Each case below is a fixture and the expected behavior.

1. **`end_turn` with two `text` blocks.** The JSON comes from the last block.
2. **`end_turn` with keys in a different order.** The result is unchanged, because values are read by key and their order can vary.
3. **`refusal`.** Claude declined for safety reasons, so the output may not match the schema. The function does not assume valid JSON.
4. **`max_tokens`.** The output may be incomplete. The function reports that `max_tokens` should be increased.
5. **Schema failure on Amazon Bedrock.** Output that never matches the schema arrives there as a 400, or as an `error` event on a stream, in place of a 200 with `stop_reason: "schema_enforcement_failed"`. The function discards the output and handles it like that stop reason, since the request itself is valid.
6. **Message thread stream interrupted mid-call.** A stream that has already sent part of the tool call ends with the same `error` event, and the expected handling matches case 5.

If the function wraps `messages.parse()` from the Python or TypeScript SDK, three more cases apply. Cut-short JSON makes the method raise an error, which the wrapper has to catch. Empty `content` leaves `parsed_output` null, which the wrapper has to check. A request with server tools should be routed to `messages.create()`, because `messages.parse()` reads only the first `text` block.